Imagine Claude Sonnet 5.5 has finished every other task and said all it has to say, while a job on another system is still running as an async call on the Messages API. It now needs to hold until a result comes in. It does so by calling a tool that your application declared in `tools` and that your application also answers. In async tools, the feature for sending slow results later on select Claude models, this is the wait tool.